**Confirming the Sentry organization and project during setup**

So that the triage target is confirmed with the user and not guessed, the setup conversation of the Sentry triage quickstart for Claude Managed Agents needs a way to list real organizations and projects. An authenticated Sentry MCP connection makes that listing possible. Should Claude say that the `sentry` server is unauthenticated, signing in through the `/mcp` command in Claude Code fixes it. The connection comes from Sentry's Agent Plugin for Claude Code, which the guided setup in anthropics/claude-quickstarts relies on.